A product counsel who has already finished the cold-start interview (the first-run setup of Anthropic's Product Counsel plugin) may later want to update a single item, such as an escalation contact, a risk calibration threshold, the marketing claims posture, the launch review framework or a matter workspace path. Repeating the full interview and editing YAML by hand are both unnecessary. The product-legal plugin in the anthropics/claude-for-legal GitHub repository provides a customize skill for this case, run as `/product-legal:customize`.